**Q: What does connecting Zoom do for grow-pipeline, and why does it go through recordings one month at a time?**

In the `grow-pipeline` skill of Anthropic's Small Business plugin, the Zoom connector adds recorded discovery and sales calls to Step 4, the logging step where `crm-autopilot` records each touch with a prospect. Access is read-only, and it covers only meetings the owner hosted or attended.

The month-by-month pattern comes from a limit on Zoom's recordings list, which covers a one-month window per call to the connector. A request for a longer range is one it cannot return, so the skill has a sweep of recordings ask for each month in turn.